**We have Claude Opus 4.8 write very long technical manuals, maybe 200K tokens each. Nobody's waiting on them in real time. What's the right way to send these?**

Send them through the Message Batches API. Claude Opus 4.8 has two output ceilings, and which one applies depends on the API. The synchronous Messages API stops at 128K output tokens, too few for a 200K-token manual. On the Message Batches API the model supports up to 300K output tokens, provided you include this beta header:

```
output-300k-2026-03-24
```

The 300K limit is a beta feature and applies to batches only. Batching also lowers the bill: Batch API requests get a 50% discount on both input and output, against base prices of $5 and $25 per million tokens for Claude Opus 4.8.